The role gate in Claude Enterprise controls whether a group's role includes a given connector, meaning Claude's access to an outside application such as a wiki or drive. It is set by an Owner or Primary Owner. If the role gate is closed for a member's group, that group doesn't have the connector, although other groups in the organization may. It is one of three gates, with the organization gate and member gate, that must all be open.